Untrusted ticket text in Launch Radar is confined to a single tier, and what leaves that tier is a JSON list of launches that is length-capped and schema-validated. The worker exposed to the tickets has just two tools, `Read` and `Grep`, and reaches Linear, Jira (atlassian) and Asana through read-only connectors. In Anthropic's anthropics/claude-for-legal repository, where this Managed Agent template is published, that worker is named `tracker-reader`.